# Questions and answers on generating TRES Finance reports with Claude Code

**What does tres-report-create do?**
It is a skill in the TRES Finance plugin, a blockchain accounting plugin for Claude Code in the anthropics/claude-plugins-community repository. Using the tres-mcp MCP server and GraphQL against the BFF, the TRES service that handles the queries, it picks the report, triggers the export, verifies that a report row was created, polls until the status is `DONE` and returns the presigned download `link`. Downloading and analyzing the file is an optional last stage.

**Is the skill's report table complete?**
Not necessarily, because the org catalog changes over time. The authoritative list comes from this query:

```graphql
query { availableReportTypes { name exportType entitiesType llmDescription } }
```

When a requested report is absent from the table, Claude is told to derive it from the schema instead of guessing.

**Which reports use the same value for format and category?**
Each report has an `exportFormat` and an `entitiesType`. The two match for Historical Balance Format (HISTORICAL_BALANCE), Staking Rewards & Positions (STAKING_DATA), Audit Trail / Log (AUDIT_LOG) and Login History (LOGIN_HISTORY). Cost Basis Inventory differs: its `exportFormat` is COST_BASIS_INVENTORY, its `entitiesType` is BALANCE, and it needs special handling with extra parameters.

**Can an export fail while the GraphQL `errors` array shows nothing?**
Yes. The skill states that the BFF validates variable types strictly and answers a wrong type with HTTP 400, creating no report. The MCP `execute` tool places that failure in an `error` / `error_type` field, which is why it can go unnoticed by anyone reading only `errors`.